**Claude hit `Message too large for cross-session delivery`. I figured it was a glitch and told it to retry. Shouldn't that work eventually?**

It won't, because identical text fails identically. Claude Code refused the message because its serialized form is over the 1,048,576-character limit for a cross-session message, meaning a message Claude sends to another of your sessions on this machine. The recipient received none of it.

Each message has to fit under the limit, so ask Claude to do one of these:

* Summarize the message.
* Put the bulk content in a file the recipient can read and send the file's path.
* Split the content across several shorter messages.

The error in the sending session's tool result shows your message's size next to the limit.